A school district's purchasing officer, Amara, keeps being surprised when supplier contracts come up for renewal. She would like to ask in ordinary sentences when each one renews and what the district has promised to do, instead of opening the documents one at a time.

The Claude marketplace listing for the Docusign plugin describes this kind of use. It says that users can do three things:

- use natural language to connect with their agreement data;
- instantly surface insights such as renewal dates and key obligations;
- create automated workflows, which the listing says keep a business "moving faster and with less friction."

Amara's two questions correspond to the two examples of insights that the listing names: renewal dates and key obligations. She would start at claude.com/marketplace/plugins/docusign, where the "Add to Claude" button adds the plugin.